Hours of manual account research become a single query, according to a claim made on one plugin page in the Claude marketplace. The research in question is the study of a company: the technologies it uses, who works there, what roles it is hiring for and how its teams are structured. That claim closes the description in the listing for Sumble, a plugin used from within Claude.